**A command-line tool that reports two failures and propagates the rest (Claude, Rust)**

Picture a small Rust utility that asks Claude a question. It should show the answer on success, print a short notice when it is throttled or runs out of time, and let every other problem reach its caller. With the `anthropic` crate, those cases map to `Ok(message)`, `CallError::Api` guarded by `ApiErrorKind::RateLimit`, `CallError::Timeout`, and a catch-all `Err(error)`.

```rust
use anthropic::{ApiErrorKind, CallError};

match client.messages().create(params).await {
    Ok(message) => println!("{}", message.text()),
    Err(CallError::Api(error)) if error.kind() == ApiErrorKind::RateLimit => {
        eprintln!("Slow down: {error}");
    }
    Err(CallError::Timeout(error)) => eprintln!("No reply in time: {error}"),
    Err(error) => return Err(error.into()),
}
```